**Debug output that includes the bearer token**

A developer adds a diagnostic tool to an MCP server and has it return the details of the incoming request, bearer token included. That isn't allowed on a server called by a self-hosted Claude Managed Agents deployment, so the token has to be left out of the output. Pasting a token into the text that explains a tool is ruled out as well. The owner's obligation is to keep tokens out of tool results and tool descriptions.